A translation agency's developer sees an odd pattern: the agent's drop folder mounted fine on day one, then failed at every start after the first translation landed in it. He had granted write permission only, reasoning that the agent just deposits files there. On Claude Managed Agents for Amazon Bedrock (beta API), a folder that the role can write but not read can mount while it is empty, then fail at each sandbox start with `s3_access_denied_error` once it holds a file.

The role that matters is the execution role of the sandbox named by `environment_id`, not the session's IAM role in `execution_identity`. For an `s3_mount` resource, that execution role must be able to list and read the folder, whether `mount_as` is `read_write` or `read_only`. For an `s3_object` resource, a single copied file, it must be able to read the object.